Moving designs, prototypes, and files among the tools a team already relies on is the job of a set of connections to Adobe, Canva, Gamma, Lovable, Miro, Replit, Vercel, and Wix. A person can send visuals and slides on to those apps and keep working there. The product on Anthropic's side of these eight connections is Claude Design.